To find out why a request fails to reach the Claude API and produces a connection error, start by determining whether something on your side is stopping the traffic. The things to examine are your firewall rules and any network restrictions, either of which could be blocking access to the Claude API endpoint. If you find such a block, the next step is adjusting those settings to permit the connection.